A developer whose Zoom Windows Meeting SDK application is still failing has five more things to try. First come the SDK logs, then debug output, then a check of which SDK version is in use, then a look at complete working code, and finally the Zoom Developer Forums. These five fallbacks are the "Still Having Issues?" steps of the "Common Issues & Troubleshooting Checklist", a document in the partner-built Zoom plugin for Claude, which is kept in the anthropics/knowledge-work-plugins repository on GitHub.